Some cloud session transcripts in the Compliance API live only as long as their channel or Slack workspace. They have no default retention period, yet they are deleted, and become unavailable through the API, when the channel is removed or deleted in Slack or the workspace is disconnected. Keeping them requires copying each one to an archive you own at ingestion time. These are Claude Tag session transcripts.